**We burn about 10 million input tokens and 1 million output tokens a day. How do Claude Fable 5.2 and Claude Mythos 5.1 compare for that, and would our limits shrink?**

At base prices Claude Fable 5.2 is cheaper. It charges $8 per million input tokens and $40 per million output tokens, so your day costs $80 + $40 = $120. Claude Mythos 5.1 charges $10 and $50, which gives $100 + $50 = $150.

Your limits would not shrink. Both models have a 1M-token context window, a 128K maximum output on the synchronous Messages API, always-on adaptive thinking (the model decides how much to think, steered by effort), a default effort of `high` on the Claude API and a June 2026 reliable knowledge cutoff. Claude Mythos 5.1 is available only to organizations verified through Anthropic's verification programs.